**Python SDK: how do I mark a customer's user profile as suspended and drop a metadata key in one call?**

Call `client.user_profiles.update` with the profile's ID and the two changes. Here `profile_id` holds the `uprof_` ID you stored when you created the Claude Platform user profile:

```python
client = anthropic.Anthropic()

profile = client.user_profiles.update(
    profile_id,
    external_user_details={"account_status": "suspended"},
    metadata={"trial_cohort": ""},
)

print(profile)
```

Setting `account_status` to `"suspended"` inside `external_user_details` replaces the stored status and records your own decision about the account. The empty string deletes the `trial_cohort` key, because `metadata` merges key by key. Fields and metadata keys that the call leaves out stay unchanged.